The regular expression `/[^\n\x20-\x7e]/g` matches any character that is neither a newline nor printable ASCII. In a TypeScript approval prompt for Anthropic's beta browser toolset, it rewrites those characters as `\uXXXX` escapes after `JSON.stringify`:

```typescript
const shown = (value: unknown): string =>
  JSON.stringify(value, null, 2).replace(
    /[^\n\x20-\x7e]/g,
    (match) => `\\u${match.charCodeAt(0).toString(16).padStart(4, "0")}`
  );
```

Apply it to both the page URL and the call's input before a person sees them, since either can carry text from the page.